A page holding a single chart and nothing else is a bad layout for an initiation report, and so are several pages of pure text or charts bunched at the end of sections. The alternative Claude aims for is a chart appearing every 200-300 words, so that each page shows text and visuals together at 60-80% density. These targets come from Task 5 (Report Assembly) of the initiating-coverage skill, which Anthropic publishes in its anthropics/financial-services repository.